Students using a debate practice app want to read how Claude weighed both sides before it gave a verdict. The designer has mocked up a box that types this out in real time during the wait.

The thinking display setting `"summarized"` supplies the content. With it, the `thinking_delta` events in a Messages API stream carry a summary of Claude's reasoning in their `thinking` field. On Claude 4.7 and later models and Claude Mythos Preview it has to be chosen explicitly, because their default, `"omitted"`, sends no text.

The mockup's timing isn't guaranteed. Depending on the model, the summary either streams while Claude thinks or arrives after the reasoning ends. The box needs a placeholder state for the second case, and it should label the text as a summary of the reasoning.